`company-profile.md` is a file shared by the plugins in Anthropic's anthropics/claude-for-legal repository, stored at `~/.claude/plugins/config/claude-for-legal/company-profile.md`. The cold-start interview of the `product-legal` plugin looks for it. If it exists, Claude reads it, shows a one-line confirmation and, once the user confirms, skips the company questions and goes to the plugin-specific ones. If it does not exist, Claude asks the company questions and writes the answers to the shared profile, following the template at `references/company-profile-template.md` in the plugin root.